Claude Sonnet 5.6, Claude Sonnet 5.5, Claude Sonnet 5 and Claude Sonnet 4.6 are the Sonnet models listed for Enterprise Frontier Safeguards (EFS) for customer traffic on the Claude API and Claude Models on Google Cloud (Anthropic managed). A company that serves Claude to its own customers can offer EFS with these four models through the Messages API, in beta. EFS keeps eligible customers' safety data in a bucket that the company or the customer holds.